`kubectl scale` with `--replicas=0` stops the servers of self-hosted Claude Managed Agents on Kubernetes before a restored database is swapped in under the current database's name. A `kubectl wait` follows, allowing up to 90 seconds for pods labeled `anthropic.com/role=server` to be deleted. Here `$server` holds the name of the server's Deployment:

```bash
kubectl -n cma-server scale deployment/$server --replicas=0
kubectl -n cma-server wait --for=delete pod -l anthropic.com/role=server --timeout=90s
```